**Runbook: bringing one Slack channel under Terraform management in Claude Tag**

Use this runbook when you don't yet know whether a channel already has Claude Tag settings. It relies on Anthropic's Terraform provider and the Claude Tag API, which is in beta and limited to Claude Enterprise organizations.

**Credentials.** Meet the Claude Tag API prerequisites, and export an Enterprise Admin API key as `ANTHROPIC_API_KEY`. Give the key `read:claude_tag`, and `write:claude_tag` too, because both branches end in an apply.

**Decision.** Look the channel up with the Claude Tag API.

*Branch A: nothing comes back.* Declare the channel with Slack's own IDs and run `terraform apply`. This block sets the channel up, turns Claude on and saves instructions:

```hcl
resource "anthropic_beta_claude_tag_slack_channel" "releases" {
  slack = {
    workspace_id = "T01ABCD2EFG"
    channel_id   = "C0123456789"
  }

  settings = {
    enabled      = true
    instructions = "Start with what shipped, then any follow-up."
  }
}
```

*Branch B: the channel is returned.* It's already set up. Applying a partial resource here would permanently clear the stored settings absent from `settings`, and that can turn Claude on or off. Either write out every setting worth keeping, or import the channel:

1. Find the channel's `slch_` ID. This differs from Slack's channel ID.
2. Write an `import` block in place of a resource block:

   ```hcl
   import {
     to = anthropic_beta_claude_tag_slack_channel.releases
     id = "slch_011CZkZmRt4vNq8sHbYw2KdX"
   }
   ```

3. Run `terraform plan -generate-config-out=channel.tf`, which puts a resource block holding the stored settings into `channel.tf`.
4. Read the generated settings.
5. Run `terraform apply`. The `import` block is no longer needed afterward and can be deleted.